**How do I get a chart out of a Claude chat? I can't see any buttons for it.**

Move your pointer over the chart. On Claude.ai, hovering over a chart that Claude created in chat reveals its options: you can copy it as an image or save it as an Artifact.

Copying gives you a picture of the chart. Saving it as an Artifact is the choice when you want to revisit it. With a chart of grant options, for instance, the saved Artifact lets you return partway through the funding season, tell Claude which application you've submitted, and have the chart redrawn.